**Can the Corporate Legal plugin do board minutes in our own style, and do I have to tell it when the meetings are?**

It can, and it finds the meetings for you. The board-minutes component of the Corporate Legal plugin, listed in the Claude marketplace, drafts minutes for board or committee meetings in your house format. Its listing says that it auto-detects upcoming board and committee meetings from your calendar. You still supply the meeting content: board-minutes asks for the agenda and for any slides or pre-read materials.